**Is paying for a request myself always an option under Linked billing?**

Not for every organization. Linked billing, a beta feature of Claude Platform OAuth, normally lets you choose on each Claude API request whether you or your linked customer pays. You take the charge by setting `bill_to` to `self` in the body's `billing_policy` field, or by leaving `billing_policy` out.

The exception is an organization that Anthropic has limited to billing customers. If that limit applies to yours, you can't pay for requests yourself, so a design that covers part of a customer's usage from your own account isn't open to you.